`client.messages.create` sends a request to Claude in Microsoft Foundry when `client` is an `AnthropicFoundry` instance from the `anthropic` Python SDK. The example authenticates with an API key and calls Claude Opus 5.6. Swap in your resource name, and set `model` to your deployment name if you customized it.

```python
import os
from anthropic import AnthropicFoundry

client = AnthropicFoundry(
    api_key=os.environ.get("ANTHROPIC_FOUNDRY_API_KEY"),
    resource="example-resource",
)

message = client.messages.create(
    model="claude-opus-5-6",
    max_tokens=1024,
    messages=[{"role": "user", "content": "Hello!"}],
)
print(message.content)
```